The Bird plugin for Claude has tools that are generated from Bird's live API, which is the same surface that Bird's own dashboard runs on. Bird's Claude marketplace listing draws two consequences from this design. One is stated as "Whatever your account can do, Claude can do here." The other is that the tool list shown in a user's client is always the current one and grows as Bird does.